It is 3 a.m. on a public holiday, and Aiko, a new parent, has been telling Claude how overwhelmed she feels. She wants a human voice but has little money, doubts anyone is working, and doesn't want to wake the baby by talking.

The crisis helplines that Claude points to fit her situation. These are free services, although her carrier's standard phone, texting, or data rates may apply. The people answering are trained, and could be volunteers, counselors, or individuals who have been through similar situations. Helplines can usually be reached in more than one way, often phone, text, and/or online chat, so she can look for one with a silent option. Most run around the clock, every day of the year, though not every one does. She can look up services at claude.findahelpline.com.